**Adding a new text document to a memory store on Amazon Bedrock**

To put a new text document into a memory store through Amazon Bedrock, send a `POST` request to the store's `memories` collection:

```
https://bedrock.$AWS_REGION.amazonaws.com/anthropic/v1/memory_stores/$MEMORY_STORE_ID/memories
```

Here `$AWS_REGION` is the AWS region and `$MEMORY_STORE_ID` identifies the store. Such a document is called a memory, and the Claude API operation that makes one is named Create a Memory. It is in beta, and its route without the host is `/anthropic/v1/memory_stores/{memory_store_id}/memories`.